**How can I cut the wasted turn where Claude only asks to see the screen?**

*Latency matters in my computer use agent (`computer_toolset_20260801`). Sometimes a group of actions ends on `type`, and I then wait for Claude to request a screenshot.*

Supply the picture yourself. If a batch action (several computer calls in one response) doesn't end with `screenshot`, capture the screen and add it as an extra `image` block on the batch's last `tool_result`. Claude then always receives the current state, which saves a round trip:

```json
{
  "type": "tool_result",
  "tool_use_id": "toolu_01Ppr3sZ3TnE9m6VUu4RyH2K",
  "toolset_name": "computer",
  "content": [
    { "type": "text", "text": "OK" },
    {
      "type": "image",
      "source": {
        "type": "base64",
        "media_type": "image/png",
        "data": "iVBORw0KGgo..."
      }
    }
  ]
}
```

Prompting is the alternative: tell Claude in the system prompt to end every batch with a screenshot.